**Q: Odd one. `GET /v1/organizations/plugins` returns plugins that our CI never uploaded. I thought the Plugins API only listed what was published through it. Is this a bug?**

That's normal behavior. The Plugins API inventories the plugins in your Claude Enterprise organization, and the API isn't the only way for them to arrive. Both members and administrators can add plugins in claude.ai, so the list can include entries that none of your pipelines created.

If you compare the inventory with your CI's publishing records, expect that the two may differ, and write the comparison to tolerate extra plugins. Plugins published by Anthropic don't explain the extras, because the Plugins API doesn't inventory those.